A quoting clerk wants to price a longer version of a shaft collar the shop made last year, and she worries that stretching the old model will overwrite the released design.

The Claude for Manufacturing plugin handles this with its "open, apply, save as new" sequence, used by the `design-space-explore` skill and by path B of `rfq-to-quote` and laid out in `adapt-prior-model.md`. Before any parameter change, the open model is copied to a new name and the copy becomes the active document. The active document's name is read back before the first write. New parameter values are then applied in the new document only. The prior model is never saved, never edited in place and never the active document during a write. One caution applies: the sequence has not been run through the connector in the repository.